**`find_one_by` on `anthropic_skill`: what can it filter on?**

One thing: the skill's source. In the Anthropic Terraform provider (`anthropics/anthropic`), the `find_one_by` argument of the `anthropic_skill` data source contains a single attribute, `source`, which is an optional String. When you provide it, only skills from that source are returned. Setting it to `"custom"` returns only user-created skills, and setting it to `"anthropic"` returns only Anthropic-created skills.

```hcl
data "anthropic_skill" "mine" {
  find_one_by = {
    source = "custom"
  }
}
```

Those two strings are the documented filter values for `find_one_by.source`. Swap in `"anthropic"` to limit the lookup to skills that Anthropic created.